**I put `context_management` on my usual messages call. What else is missing?**

*I assumed context editing was a plain parameter like any other.*

Context editing on the Claude API is in beta, so two more things are needed. Send the request through the SDK's beta namespace, `client.beta.messages.*`, and include the beta `context-management-2025-06-27`. The strategies, meaning the kinds of content to prune, are listed in `context_management.edits`:

```json
{
  "context_management": {
    "edits": [{"type": "clear_tool_uses_20250919"}]
  }
}
```

The type shown there clears old tool results. If thinking blocks are what you want removed from a long-running agent's transcript, the type is `clear_thinking_20251015`. Both strategies prune: the cleared content is removed and no summary replaces it.